**One of my engineers may be nominated for Anthropic's FDE Residency. What actually happens during the first four days?**

The 4-day intensive that opens the Frontier Deployed Engineer (FDE) Residency, a Claude Frontier Academy program, combines building and grading. For three days, residents work in person on a Claude system for a simulated enterprise. They carry it through the whole arc, from the first customer request through security review to handover. On the fourth day they are graded on a new scenario, distinct from the one they practiced on. Residents who pass earn their first badge, Claude Resident Engineer. The 12-week residency at their own organization comes after this stage.